A call center supervisor watches an experienced rep dig through internal documents for a billing answer she has given a dozen times. Ticket volume is climbing, and he has to explain to his boss why every fix seems to cost something.

Fergal Reid, VP of AI at Intercom, described this bind in Anthropic's case study on Intercom, the customer service company whose AI agent Fin runs on Claude. "Customer support is very expensive to deliver," he said. In his account, support reps spend a lot of time searching for authoritative answers, even for questions they have seen before. Businesses, meanwhile, must choose among three options: slower response times, lower quality, or hiring to scale their team "in an unsustainable fashion." The case study presents these pressures as the challenge Intercom set out to meet with Fin.